A marketing lead messages Lukas, a commercial lawyer, asking whether a new promotion changes what he concluded about a similar one in the spring. He has ten minutes before a meeting and no memory of the details.

Lukas has already set up the Legal plugin's `/brief` skill in Claude Cowork, so he runs it on demand for this one question. The skill already knows where his reviews live, which means the prompt doesn't need to explain where to look. It only has to carry the question:

```
/brief does [the new request] change our conclusion on [the prior review]?
```

He replaces the first blank with the new promotion and the second with his spring review. A cited answer comes back in minutes, and Lukas reads the source behind the finding he relies on before he replies.